**Anthropic Trust Center and Claude for Government reviews**

The Anthropic Trust Center, at trust.anthropic.com, is where reviewers assessing Claude for Government request access to assurance materials. Those materials include the security architecture overview, the SOC 2 Type 2 report, and the penetration testing summary. The security architecture overview is the one that covers the detailed threat model and isolation design for the Claude Desktop sandbox.